During tool use, a reply from the Claude Messages API can contain more than text: `thinking` blocks and `tool_use` blocks may be part of it, and they have to go back to the API exactly as received. The way to meet that rule is to leave the reply untouched. To continue the conversation, place the response's whole `content` in `messages` as an `assistant` message, and follow it with the next `user` message.